**Q: My MCP server already reports "Error executing tool book_room" when a booking fails. Claude knows it failed, so isn't that enough?**

It tells Claude that something failed, but not why. The ID might be wrong, the room might already be booked, or the booking API might be down. Each cause needs a different next step, and a bare message leaves Claude guessing among them.

Compare this version:

```plaintext
Error executing tool book_room: No room has the ID 612. Call find_available_rooms to look up the room's ID.
```

This message makes recovery possible. Claude can call `find_available_rooms`, the tool that lists room names and IDs, and learn that "Room 612" is only the name on the door while the ID is 17. It can then call `book_room` again with 17.